**Two tokens, and the rule field that times only one**

An Azure pod that calls the Claude API through federation handles an Entra token, which it presents, and an Anthropic access token, which it gets back from `POST /v1/oauth/token`. The SDK renews the second one for you. How long that returned token lasts is configured on the federation rule with `token_lifetime_seconds`. Changing the field does not lengthen or shorten the Entra token.